**A colleague told me Claude Security won't work unless we enable Claude Code in the cloud. True?**

In general it is optional for Claude Security, the beta vulnerability scanner for Claude Enterprise accounts. What it changes is how fixes get run: with Claude Code in the cloud enabled, users can run suggested fixes in the cloud, and without it they copy a prompt into their own Claude Code. One case does depend on it: scanning GitHub Enterprise Server repositories requires the instance to be already connected to Claude Code in the cloud. If your organization uses Claude Code in the cloud today, most of the Claude Security setup is already done.